Full setup, the 15-minute option in the corporate-legal plugin's cold-start interview (Anthropic's claude-for-legal repository), builds on what the 2-minute quick setup captures. It adds the user's real materiality thresholds, house consent and minutes formats drawn from seed documents the user shares, the entity list and compliance cadence, the deal-team briefing cadence, and the escalation matrix. A user who chose quick setup can upgrade at any time by running:

```
/corporate-legal:cold-start-interview --full
```